**Where long Bash output goes in Claude Code**

A 2,000-character preview plus a file path is the most Claude sees directly, in a local Claude Code session, when a successful Bash command prints more than roughly 30,000 characters. The output is written to a file in the session directory, which is cut off after 64 MiB, and Claude can open or search it for anything the preview omits. This is Claude Code's default inline output limit for a valid result, adjustable with the `bashOutputMaxChars` setting. Failed commands have their own limit.